**Code review: a Compliance API script with no version header**

The change under review adds a shell script that reads the Activity Feed from the Claude Compliance API. The author plans to reuse its request pattern later for chats and session transcripts in a Claude Enterprise organization.

```bash
curl --fail-with-body -sS \
  "https://api.anthropic.com/v1/compliance/activities?limit=1" \
  -H "x-api-key: $ADMIN_API_KEY"
```

**Comment 1, blocking.** The request has no `anthropic-version` header, which is required on every Compliance API call. Without it, behavior depends on the endpoint: some return a 400 `invalid_request_error`, and the others process the call as `2023-06-01`. Since this pattern will be copied to other paths, set an available version now so that it works everywhere:

```bash
curl --fail-with-body -sS \
  "https://api.anthropic.com/v1/compliance/activities?limit=1" \
  -H "x-api-key: $ANTHROPIC_COMPLIANCE_ACCESS_KEY" \
  -H "anthropic-version: 2026-10-21"
```

**Comment 2, blocking for the follow-up work.** The revised call also swaps the credential. An Admin API key with the `read:compliance_activities` scope can read the feed, but the planned content calls need a Compliance Access Key, the key type with scoped permissions. Reading chat content, files, and project attachments requires one, and so does deleting chats, files, and projects on demand.

**Comment 3.** Sessions follow the same rule. Listing the sessions that users run in Claude apps and agents, such as Cowork and Claude Code, and retrieving their transcripts both require a Compliance Access Key. The key must carry the scope relevant to each endpoint it calls, so check its scopes before extending the script.